# What Claude Cowork Does

Claude Cowork handles whole tasks across a person's files and connected tools, and it delivers finished work. A task has three parts. Cowork reads from folders and from the services the user has connected, carries out the work over many steps, and saves the result somewhere the user can open it.

Typical requests show the scale of work involved:

- Turn the research in this folder into a one-page brief.
- Write a status summary from last week's Slack and Linear activity.
- Update the forecast model with the figures from these PDFs.

Two ideas explain how Cowork gets what it needs for requests like these.

The first is the plugin. A plugin is a package built for a role, and it bundles that role's skills, connectors, and slash commands. Cowork's guided setup installs a plugin matched to the role the user picks, so the user finishes setup with a starting point for real work instead of an empty session.

The second is the working location. The chat bar has an option named **Work in a folder**, which sets where Claude reads context from and where it saves finished work. The location can be a folder on the computer, which is available in the Claude desktop app, or it can be a Project.

After the location is set, Cowork finds the relevant material there on its own. It writes its output to the same place as a real file, which the user can open, share, or continue editing.